The next person who edits a skill can reintroduce a bug when an important condition rests on a parenthetical, and the contributing guide for anthropics/claude-for-legal asks authors to write with that risk in mind. If a gate comes with an exemption, the exemption belongs in a sub-bullet that narrows it, and the heading itself states the gate. Reversing that arrangement is ruled out. The Claude for Legal guide phrases the instruction as writing the gate header so the gate is default-on.